**Q: My `FileChanged` hook compares `event` to `"delete"` and the type checker flags it. What are the real values in the TypeScript Agent SDK?**

`"delete"` is not in the union. `FileChangedHookInput`, the input whose `hook_event_name` is `"FileChanged"`, allows exactly three values for `event`: `"change"`, `"add"` and `"unlink"`. Spellings such as `"create"` or `"modify"` fail type checking for the same reason. The input also carries `file_path`, a string. Both fields are required, so a `switch` over the three event values is exhaustive.

```typescript
type FileChangedHookInput = BaseHookInput & {
  hook_event_name: "FileChanged";
  file_path: string;
  event: "change" | "add" | "unlink";
};
```